Landscape designers using a garden-planning chat upload their own yard photos, and a remote tool answers each change with a freshly rendered layout. The developer tracks how many pictures go into a request, but his counter includes only the user uploads.

That tally is too low. The layouts arrive through the MCP connector, a beta feature of the Messages API that calls remote Model Context Protocol (MCP) servers, here with `claude-opus-5-6` and the `mcp-client-2026-11-21` header. Each layout is an `image` block inside an `mcp_tool_result` block. Continuing the conversation means sending the assistant message back unchanged, and any tool images sent back that way count toward the request's image limits. A session with many rendered layouts carries them into later requests, so the counter should add the `image` blocks found in `mcp_tool_result` content to the uploaded photos.